# Troubleshooting Claude Tag channel removals and reverted settings in Terraform

These entries apply to the `anthropic_beta_claude_tag_slack_channel` resource in Anthropic's Terraform provider, which manages a Slack channel through the Claude Tag API. The API is in beta and limited to Claude Enterprise organizations.

**The API refuses the removal.**
Check whether Claude is on in the channel. A removal is usually refused in that state, and an inherited "on" value triggers the refusal too, so a `settings` block with no `enabled` line is not proof that Claude is off. Write the value explicitly and apply it, together with `deletion_protection = false`, before deleting the resource block:

```hcl
  deletion_protection = false

  settings = {
    enabled = false
  }
```

One exception exists. Under a restricted compliance configuration, a removal works with Claude still on, and `enabled` should be left as it is.

**Claude is active again in a channel that was removed.**
A removed channel inherits whether Claude is on, so Claude can come back. If the aim for a channel is only to switch Claude off, leave its resource in the configuration with `enabled = false` and skip the removal.

**A setting that someone changed by hand went back to its old value.**
Terraform reverts manual edits. The next `terraform apply` undoes most changes that were made outside Terraform. Make the change in the configuration instead. Claude Tag read-only mode addresses the cause, since it stops most manual edits before they are made.